**Converting a v1 Go message literal with `Role` and `Content` to SDK v2 (Claude API)**

A Go literal that set the role as a field was the v1 way to hand-write a Claude API message. Under v2 (API version `2026-10-21`), the role is expressed by which type you fill in, and that type marshals the role itself, so `Role` is left out.

```go
// v1
anthropic.MessageParam{
	Role:    anthropic.MessageParamRoleAssistant,
	Content: blocks,
}

// v2
anthropic.MessageParam{OfAssistant: &anthropic.AssistantMessageParam{
	Content: blocks,
}}
```

Apart from key order in beta system messages, the JSON matches v1. For a user message, put a `*UserMessageParam` in `OfUser`; for a system message, put a `*SystemMessageParam` in `OfSystem`.